This Claude Code deep link combines the `repo` and `q` parameters:

```text
claude-cli://open?repo=acme/payments&q=Investigate%20the%20failed%20deploy%20of%20payments-api.%0ACheck%20recent%20commits%20to%20main%20and%20the%20last%20successful%20build.
```

Clicking it opens a new terminal window, starts Claude Code in the user's local clone of `acme/payments`, and fills the prompt box with the decoded text:

```text
Investigate the failed deploy of payments-api.
Check recent commits to main and the last successful build.
```

The user can edit the prompt before pressing Enter to send it.